A program manager is scheduling work on an AI feature for European customers and needs to know when the EU's transparency duties for AI fall due. An older planning document may assume more time than is left.

The currency watch in Anthropic's claude-for-legal product-legal plugin, current as of May 2026, says the EU AI Act transparency obligations are now on a shortened timeline. According to the file, the Digital Omnibus set the grace period to 3 months, and the deadline is December 2, 2026. The manager moves that date into the schedule. The file warns that it goes stale and that entries should be verified once its last-verified date, 2026-05-10, is more than 90 days old, so she asks counsel to confirm the deadline if that point has passed.